**Do running Claude Code sessions pick up policy changes?**

Developers usually don't need to restart Claude Code after an administrator edits the organization's managed settings. A changed policy file is reloaded when it changes, MDM or OS-level policy and the HKCU registry value are checked every 30 minutes, and server-managed settings are polled hourly. A few changes are held until a new session begins. That group contains some server-managed settings, some user-editable keys, and the keys `requiredMinimumVersion` and `forceRemoteSettingsRefresh`.